**I assumed the Conviso MCP Server only has one tool for issues that dumps them all, and nothing for vulnerabilities or companies. Have I got that wrong?**

You have. The Conviso MCP Server, which exposes the Conviso Platform to MCP clients, lists two issue tools, the singular `get_issue` and the plural `get_issues`. Vulnerabilities have a tool as well, `get_top_vulnerabilities`. Companies get two: `get_companies` and `get_company_info`. Together, the listed tools in this group are:

```
get_companies
get_company_info
get_issue
get_issues
get_top_vulnerabilities
```

On the write side, the server's curated shortcuts also include changing an issue's status and creating vulnerabilities.